The Quick Start Path in the zoom-meeting-sdk-windows skill (partner-built Zoom plugin, anthropics/knowledge-work-plugins) is a seven-step order for people new to the Zoom Windows Meeting SDK:

1. Read the architecture pattern.
2. Fix build errors.
3. Implement authentication with JWT.
4. Fix callback issues, which concern the Windows message loop.
5. Implement the required virtual methods.
6. Capture video, a step marked optional.
7. Troubleshoot any issues that remain.

Each step points to one document inside the skill.